A research assistant built by Oluwaseun's team at a market-research firm holds very long conversations, and the team trims old history with hand-written code. They would also like to drop earlier reasoning from the conversation and give Claude packaged task know-how.

Two releases of the Anthropic Java SDK matter here. Version 2.8.0 (2025-09-29) added support for Claude Sonnet 4.5 and context management features, and it exposed a sleeper option on the client. Version 2.10.0 (2025-10-29) extended context management with the ability to clear thinking, and it added support for Agent Skills. So 2.8.0 is enough for Claude Sonnet 4.5 with context management, but clearing thinking and using Agent Skills both arrived only in 2.10.0. Since the team wants everything, 2.10.0 is the version to reach.